**What still loads when `allowedPluginMcpServers` is set**

`allowedPluginMcpServers` restricts MCP servers from marketplace and user-installed plugins in Code sessions of Claude Desktop on 3P, but it leaves the organization's own servers in place. The managed servers from `managedMcpServers` still load, and so do the servers from the organization plugins directory. There is one exception: if `isLocalDevMcpEnabled` is also `false`, the `.mcpb` and `.dxt` files in that directory don't start.